**Do I still need the env var to get auto mode on Bedrock?**

*Our team's setup script exports `CLAUDE_CODE_ENABLE_AUTO_MODE` for everyone running Claude Code through Amazon Bedrock. A colleague says that line is dead weight now. Who's right?*

Your colleague is, provided you run Claude Code 2.1.207 or later. That release, dated July 11, 2026, made auto mode available on Bedrock, Vertex AI and Foundry without the `CLAUDE_CODE_ENABLE_AUTO_MODE` opt-in. On those three platforms the switch now points the other way: auto mode is offered unless you turn it off, which you do with `disableAutoMode` in settings. Before you delete the export, run `claude --version` on the team's machines to confirm nobody is on an older build.